**`missing_scope` errors with the Claude for Government Analytics API**

`missing_scope` is an error code whose fix depends on the scope that it names. When the Claude for Government Analytics API (beta) returns a 403 `missing_scope` for `read:analytics`, use a key from the organization's **Admin API keys** page that was created with **Usage and cost reports**. A 403 `missing_scope` for `read:compliance_activities`, or a 404 `no such Compliance API endpoint`, means the request went to the Compliance API's address. A new key won't help in that case, so send the request to the Analytics API's address.